**Q: When a Claude model refuses a request, I'd like my Rust app to try a different model automatically. Do I need to write that retry loop myself?**

No. Version 0.4.0 of the Anthropic SDK for Rust (2026-12-21) added a middleware for this, `anthropic::beta::BetaRefusalFallbackMiddleware`. It handles calls made through `client.beta().messages()`, whether streamed or not. You give it a list of models, and when one refuses, it sends the request to the next model on that list. The resulting message gets a `fallback` block for each change of model, just as with the API's own `fallbacks` param. To keep a conversation on the model that accepted, pass a `BetaFallbackState` with `Call::extension`.